One shared helper builds every Claude request for a bicycle repair shop's support bot, which is written in Go. It hardcodes a single beta name, `compact-2026-01-12`, because the bot started out with compaction. Now the developer wants old parts-lookup results cleared from long chats, and he assumes that the same beta name covers this too.

It does not. In the Anthropic Go SDK, the context-management edit types are beta features split across two betas:

- `BetaCompact20260112EditParam` (compaction) needs `compact-2026-01-12`.
- `BetaClearToolUses20250919EditParam` (clearing tool results) and `BetaClearThinking20251015EditParam` (clearing thinking) need `context-management-2025-06-27`, not `compact-2026-01-12`.

The helper should choose the `Betas` value of `BetaMessageNewParams` from the edit that it sends:

```go
// compaction
Betas: []anthropic.AnthropicBeta{"compact-2026-01-12"},

// clearing tool results or thinking
Betas: []anthropic.AnthropicBeta{"context-management-2025-06-27"},
```

Both kinds of request are sent with `client.Beta.Messages.New`.